# Design note: the admin's one-time setup for Claude Models on Google Cloud (Anthropic managed)

**Scope.** Claude Models on Google Cloud (Anthropic managed) needs a Google Cloud project to be prepared once before developers can call Claude through it. An admin usually owns this task. It follows Anthropic's "Set up your account" procedure, which also lists the permissions required.

**Before starting.** A company that has an existing discount should first contact its Anthropic or Google Cloud account representative. The order is important because a discount can't be applied to usage that has already happened.

**What the procedure covers.** It opens with subscribing in Google Cloud Marketplace and closes with copying the workspace ID. The admin then hands that ID to the developers.

**What setup creates.** The project gets a new Anthropic organization, which stands apart from any Anthropic organization that the company already holds. The organization contains one workspace at the start, the Default Workspace. Its ID begins with `wrkspc_`, and every caller of the service needs it.

**Where the cost shows up.** Google Cloud Marketplace handles billing, so the finance team should look for charges on the Google Cloud bill and expect no separate Anthropic invoice. Billed usage includes the test requests sent during setup and any Claude Code prompts.

**Growing to more projects.** The Marketplace subscription is made a single time. To add another project, the admin repeats the "Set up your account" steps in that project, beginning at step 2.